**Q: Where's the actual text of the answer?**

*Events are flowing from my Claude Managed Agents session in Go, but I expected the reply to be one string field on the event. What am I missing?*

The agent's text arrives in an event of type `anthropic.BetaManagedAgentsAgentMessageEvent`, and it is held in blocks. Range over `event.Content` and read `Text` from each block. With the Anthropic Go SDK, inside the loop that reads `client.Beta.Sessions.Events.StreamEvents`:

```go
switch event := stream.Current().AsAny().(type) {
case anthropic.BetaManagedAgentsAgentMessageEvent:
    for _, block := range event.Content {
        fmt.Print(block.Text)
    }
}
```

`AsAny()` with the type switch picks out message events from the other kinds on the stream, such as tool use and status changes. To save the reply instead of printing it, append each `block.Text` to a string of your own in the same inner loop.